A front-end developer on Ubuntu asks Claude Code to run browser tests that launch Chromium, and the browser won't start inside the Bash sandbox. Chromium has a sandbox of its own, and that sandbox needs to create user namespaces. Electron's own sandbox, a nested bubblewrap, and the `unshare` command have the same need.

The Claude Code setting for this is `sandbox.allowNestedUserNamespaces`. It is a Boolean that defaults to `false`, applies on Linux and WSL2, and requires Claude Code v2.1.305 or later. With `true`, sandboxed commands can create user namespaces. With `false`, the key allows nothing extra and the sandbox's default applies.

The cost is weaker isolation. A `true` loosens Bash sandboxing, so code from a sandboxed command can end up running outside the sandbox. The developer would set it in `~/.claude/settings.json`, since a `true` in project settings is ignored.